Someone at a meal-kit company changed a workspace on Claude Platform on AWS last Tuesday, and nobody remembers who. The backend developer, whose menu-writing feature runs on this Anthropic-operated Claude API reached through AWS, starts sketching a chat bot that would make teammates announce such changes.

AWS CloudTrail already covers this kind of operation. CloudTrail sorts activity into Management events and Data events, and on Claude Platform on AWS these operations are logged as Management events by default:

- workspace
- external key
- telemetry destination
- compliance
- vault
- webhook
- rate limit increase request

The developer can look for the workspace operation among the Management events in the company's AWS account. Two limits apply. CloudTrail only sees requests that pass through the AWS gateway, and operations such as inference are Data events, which need explicit logging configuration and add CloudTrail charges.